Users running on Heroku or on Google Cloud Platform (GCP) who are considering Amazon Web Services have a Claude marketplace plugin aimed at both cases. Heroku and GCP are the two providers that its listing on claude.com names as supported origins for a migration. That plugin is Migration to AWS (migration-to-aws), a no-cost tool that also estimates and compares AWS pricing against the user's current provider.